**Get Google-Managed Data Controls (Claude API, beta)**

Get Google-Managed Data Controls is a beta endpoint of the Claude API, listed under the Google provider for user profiles. It is called with the GET method:

```
GET /v1/user_profiles/{user_profile_id}/providers/google/data_controls
```

The `{user_profile_id}` segment of the path identifies the profile being read. The endpoint returns that profile's encryption keys and storage buckets for Claude on Google Cloud's Agent Platform, and it reports the status of each region alongside them.